About 1 day after data was sent, Anthropic deletes any of it that remains unrecovered from a bucket failure. During such a failure no data from Anthropic reaches the bucket, so the problem should be reported to your Anthropic account team the moment it is spotted. This time limit applies to the customer-owned bucket of a Claude Platform on AWS workspace that uses Enterprise Frontier Safeguards, a beta feature.